**Q: I'm pretty new to programming and a bit nervous. With the learning-output-style plugin, how much code will I be asked to write, and do I get any help with it?**

Expect small pieces with support around them. Instead of having Claude implement everything automatically, Anthropic's learning-output-style plugin tells Claude to identify opportunities where you can write 5-10 lines of meaningful code. Those requests are meant to focus on business logic and design choices where your input matters. Claude is instructed to prepare the context and the location for your contribution, explain the trade-offs involved and guide your implementation. It is also told to give educational insights both before and after writing code.